Tab and Shift+Tab move between layers once you are inside an artboard in Claude Design, and Home and End jump to the first and last layer. Layers are the artboard's contents, such as text, shapes, and images. Return (Enter on Windows) depends on the layer: on one that holds other layers it moves inside, and on a text layer it starts editing. Shift+Return (Shift+Enter on Windows) goes up one level. Escape or Tab finishes a text edit. As you move, the editor tells screen readers what's selected and its position, such as 1 of 5.